"One dashboard per site" is the Claude for Manufacturing plugin's rule for plants with more than one location. A plant with two sites has two Operations dashboards and two Quality Registers. Each carries its site in the title, as in `<Site>: Quality Register`, and in every record key, as in `Fairview_NCR-2026-0141`. A record never lands in another site's dashboard. There is no combined multi-site view yet.